**Which event to build for each thing a Rust client tells a Managed Agents session**

While driving a Claude Managed Agents (beta) session, a Rust program may have an instruction to give, a verdict on a paused tool call, or output from a custom tool that it ran itself. Each case has its own constructor:

- An instruction from the user: `user_message(text)`
- An allow or deny verdict for a call ID: `user_tool_confirmation(id, decision)`
- Tool output for a call ID: `user_custom_tool_result(id, output)`

All three belong to one type, imported like this:

```rust
use anthropic::types::beta::sessions::events::BetaManagedAgentsEventParams;
```